**Asking about a PDF and getting references back**

Suppose an application using Claude on Google Cloud's Vertex AI needs answers about `earth.pdf` that point back to the file. The message must carry the PDF's data, a name for it and a flag that turns tracking on. This Python structure supplies all three:

```python
{
    "type": "document",
    "source": {
        "type": "base64",
        "media_type": "application/pdf",
        "data": file_bytes,
    },
    "title": "earth.pdf",
    "citations": { "enabled": True }
}
```

It is a block of type `document` with Claude's citations feature enabled.